A release manager at a small studio is about to ship a Mac video app. The developer took several class and method names from notes written months earlier, and she asks whether those names can still be trusted.

The Zoom plugin for Claude, a partner-built plugin in Anthropic's knowledge-work-plugins repository, covers this in its Video SDK macOS runbook. The runbook warns that SDK and API names can drift by version, and it says to validate current names against the docs or raw docs before release.

It lists where to look. The official docs are at https://developers.zoom.us/docs/video-sdk/macos/ and https://marketplacefront.zoom.us/sdk/custom/macos/annotated.html. The raw docs in the repo are under `tools/zoom-crawler/raw-docs/developers.zoom.us/docs/video-sdk/macos/` and `tools/zoom-crawler/raw-docs/marketplacefront.zoom.us/sdk/video-sdk/macos/`. Before she signs off, the developer should compare each name with those pages.